Before sending an AI agent its first piece of work in Slack, confirm that the agent is present in the channel you plan to use. After that check, a message to it is what hands over the task. This order, channel check first and message second, is how a new user starts working with Claude Tag, Anthropic's product for building a human-agent team.